A gym's membership assistant charged a member twice. The logs show the TypeScript process crashed partway through its charge-card tool, came back up, and ran the same charge again.

This is expected with the Claude Managed Agents reference custom tool loop, Anthropic's example client (`@anthropic-ai/sdk` 1.19.0 or later) for tools that the developer's code executes. The loop keeps each call's state from the session's own events, which lets it restart. A tool that was running when the process died runs again after that restart.

The fix belongs in the tool: custom tools used with this loop must be safe to repeat. The developer writes `callTool(name, input, signal)`, the function that does the work, so the gym's version can check its billing system for an existing charge for that member and month before creating one.